**Move to Claude Code**

**Move to Claude Code** continues a claude.ai chat in the Code tab of Claude Desktop, and it is rolling out gradually. Right-click the chat in the sidebar's list of chats to find it. If the move succeeds, a new local session opens and the original chat is archived. Selecting **Move back to Chat** in the session menu restores the chat, and the Code session remains. Claude Code saves a copy of the chat on your computer, and deleting the chat leaves that copy in place.